# Worked example: fixing a bug with Claude Tag, start to finish

A developer named Priya is in a Slack thread where teammates have described a failure in their data pipeline. She mentions `@Claude` and hands over the job with the Claude Tag bug-fix starter, which names both the repository and the deliverable:

```text
in acme/data-pipeline, reproduce the bug in this thread, fix it, and open a draft PR
```

Later she wants to know how far Claude has come. She asks in that same thread:

```text
Status check — what's done and what's left?
```

Her reply lands in the session running the task, so the answer draws on full context. Had she opened a new thread, Claude would have started a second session that knew nothing of the first.

The team then decides that the change belongs in staging. Priya redirects Claude without leaving the thread:

```text
Change of plan: target the staging config instead, and post the diff here before applying anything.
```

Nothing the session has learned about the bug is lost, and everyone in the channel can read the diff before it is applied.

With the fix half done, Priya has to step away. Files that live only in the isolated workspace behind the thread don't outlast idle recycling, whereas thread posts and pushed branches do. Before leaving, she sends:

```text
Post the draft to the thread, or commit and push what you have, then keep going.
```